Sofia's team has standardized on Node. She wants to write a small server that feeds deployment events into Claude Code, but the sample code she found uses Bun, and she wonders whether she must install a new runtime.

She doesn't have to. What she is building is a Claude Code channel, an MCP server that pushes outside events into a session. Its only hard requirements are the `@modelcontextprotocol/sdk` package and a Node.js-compatible runtime. Bun, Node and Deno all work.

The example webhook channel picks Bun for its built-in HTTP server and TypeScript support, which is a convenience. Sofia can stay on Node as long as her project includes the MCP SDK. Channels are in research preview, and a Team or Enterprise organization must explicitly enable them.